**Troubleshooting: surprises in Compliance API activity data**

These entries concern activities returned by `GET /v1/compliance/activities`, the Compliance API's activity feed.

**Symptom: keys with compliance access are unaffected after a `compliance_keys_disabled` change.**
This entry appears in the `updates` array of a `parent_organization_settings_updated` activity. It records a change to a parent organization setting that stops the parent's owners and admins from creating API keys with compliance access. The setting leaves existing keys alone, and it doesn't touch the keys of the parent's organizations. Read `current_value`, an optional boolean or null, for the state after the change, and don't treat the entry as a record of key revocation.

**Symptom: a parser fails on a missing `role` in a pending share activity.**
The activity is probably `pending_share_revoked`, which is recorded when a pending share of a project or skill is revoked before the invitee joined the organization. Its own fields are `invitee_email`, `resource_id` and `resource_type`. Only its counterpart `pending_share_created` has `role`. Check `type` before reading that field.

**Symptom: an agent activity has no workspace.**
On `platform_agent_created`, `platform_agent_archived` and `platform_agent_deleted`, the `workspace_id` field may be absent or null. When present it is a tagged workspace ID such as `"wrkspc_01HX..."`. The field is optional because org-scoped credentials may not resolve a workspace at request time, so a missing value isn't a sign of corrupt data. Identify the agent with `agent_id` instead.

**Symptom: an expected activity isn't on a short page.**
A page can contain fewer than `limit` activities while `has_more` is `true`. Continue paging until `has_more` is `false`.